**Q: After a refusal, a fallback model handled one turn. When I return to the Claude model I originally requested, has it lost the thread?**

No. Back on the model you asked for, Claude reads both models' thinking: its own blocks from before the refusal and the ones the fallback model wrote.

The gap is on the fallback turn itself. None of the permitted fallback models can read the refusing model's thinking, so the fallback model answers without that reasoning. Keep sending the whole conversation through both switches, because reasoning is lost permanently only if your code removes it. One caution: a turn that holds a `fallback` block has its own rule for which blocks to leave out when you send it back.